**Q: Connector icons and some file previews are missing in Claude Desktop for our Claude for Government organization. Is there an admin setting that would cause this?**

There is one to check: **Block nonessential services** on the **Config** page. Release 2026.11.24.1 added it, and it's off by default, so it has this effect only where it has been turned on. While it is on, Claude Desktop goes without optional features such as connector widgets, connector and website icons, and some file previews. Missing icons and previews match that list. If the setting is on and your organization wants those features back, ask an administrator to turn it off.